**How do Ctrl-C and SIGTERM reach the worker in a TypeScript or Go per-session container for self-hosted Claude Managed Agents?**

Only through wiring that you add, because `EnvironmentWorker` installs no signal handlers. TypeScript cancels through an abort signal passed in the options:

```typescript
const controller = new AbortController();
process.once("SIGTERM", () => controller.abort());
process.once("SIGINT", () => controller.abort());

await new EnvironmentWorker({ client, workdir: "/workspace", signal: controller.signal }).handleItem();
```

Go cancels through the context handed to `HandleItem`:

```go
ctx, stop := signal.NotifyContext(ctx, os.Interrupt, syscall.SIGTERM)
defer stop()

environments.NewEnvironmentWorker(client, environments.EnvironmentWorkerOptions{Workdir: "/workspace"}).HandleItem(ctx, environments.HandleItemOptions{})
```

Each call services one work item that has already been claimed. When either signal arrives, the worker is cancelled, and a cancelled worker still uploads the memory files that the agent changed before the container exits.